**Two conversations next to each other**

While planning a results page for a museum audio-guide chatbot on the Claude API, the developer is unsure whether to expect a view with the baseline's conversation on the left and the newest version's on the right. In an eval hillclimb, where variants of an app are scored round after round, a custom results page (HTML in addition to `report.html`) doesn't include that by default. A side-by-side transcript view is an extra, added when the user asks for it. By default, transcripts stay as links, since inlining them multiplies the page by cases x reps x rounds. If the developer does request the view, the held-out rule still holds: test-split transcripts are linked and never quoted or embedded.